TPM, or tokens per minute, is the unit of the token quota in Claude in Amazon Bedrock (`bedrock-mantle`). The default is 2 million input TPM. You can request an increase to as much as 5 million input TPM and 500,000 output TPM with no additional Anthropic approval. RPM, or requests per minute, is a separate limit that AWS enforces on the Bedrock side, and AWS Support handles adjustments to it.